Marta curates Claude Code plugins for a university lab. One tool isn't ready yet, and she wants to keep its row in the catalog while marking it as unavailable. She tries this in `marketplace.json`:

```json
{ "name": "spectra-tools", "source": { "source": "unsupported" } }
```

That value can't be used as a marker. A plugin entry's `source` says where Claude Code fetches the plugin from, and the type `unsupported` is a parse-time placeholder, not something a maintainer may write. Running `claude plugin validate <path>` on the marketplace reports an Error on `plugins[i].source`:

```text
source.source: 'unsupported' is a parse-time placeholder and cannot be authored
```

To clear it, Marta either gives the entry a valid plugin source, such as the relative path `./plugins/spectra-tools`, or removes the entry until the tool is ready.